A .wsp file from FlowJo and an .xml file from BD Biosciences FACSDiva are the flow cytometry inputs with native allotropy parsers, selected by the Vendor enum values `FLOWJO` and `BD_BIOSCIENCES_FACSDIVA`. For solution analysis, the inputs are .csv from Beckman Coulter Biomek (`BECKMAN_COULTER_BIOMEK`) and .xlsx from Roche Cedex BioHT (`ROCHE_CEDEX_BIOHT`). All four are on the list of natively parsed instruments in instrument-data-to-allotrope, the skill in Anthropic's Bio-Research plugin that converts instrument data to Allotrope format.